**Q: Is `localhost:8080` OK as an MCP server name on Claude Opus 5.6?**

A: It isn't. When you use the MCP connector, Claude Opus 5.6 rejects some server names, and `localhost:8080`, which contains a colon, is one of them. This is a breaking change for anyone migrating from Claude Opus 5.5, 5, 4.8, 4.7, 4.6, 4.5 or 4.1, or from Claude Sonnet 5.5 or Claude Sonnet 5, so a name that your current model takes can start failing after the switch.

Something like `example-mcp` is safe. Short names built from ASCII letters, digits, hyphens and underscores need no change. For a name outside that pattern, send a test request; if it fails, the 400 error gives the naming rules.